In her first week as an administrator at a city library system, Noor is asked to adjust how long staff can be inactive before their session ends. She doesn't know which group of settings holds that option. Her predecessor left a spreadsheet listing where each one lives, but parts of it look stale.

She can skip the spreadsheet. Release 2026.08.28.1 of Claude for Government added a search box to the Config page. It finds a setting by its name or by its description and takes the admin to it.

Noor can open the Config page and type into the search box. Part of a name, such as "idle" for "Session idle timeout", is one way in. Because descriptions are searched as well, she can also try words about what a setting does when she doesn't know its name.